**Q: I need to parse what break-trace returns. It's JSON with a fixed set of fields per break, correct?**

Correct. For each reconciliation break it traces, the break-trace skill in the GL Reconciler plugin of Anthropic's anthropics/financial-services repository returns a JSON object with five fields:

```json
{
  "key": "...",
  "root_cause": "one sentence as above",
  "owner": "ops | reference-data | accounting | upstream-system",
  "expected_clear_date": "YYYY-MM-DD or null",
  "action": "monitor | adjust | raise-ticket | suppress"
}
```

The `root_cause` field holds a single sentence in the form "⟨side⟩ ⟨did what⟩ because ⟨reason⟩". Your parser should accept either a YYYY-MM-DD date or null in `expected_clear_date`, and `owner` and `action` each take one of four listed values.